**Q: I've been deleting `bin/aomhost` from our x64 package of a Zoom Windows Meeting SDK app. Now we're adding a 32-bit build, and I assume I delete it there as well?**

No, the 32-bit build handles that folder differently. The deployment guide in the Zoom plugin (Anthropic's knowledge-work-plugins repository, based on Zoom Windows Meeting SDK v6.7.2.26830) splits the rule by architecture. For x64 and ARM64 builds, you remove the `bin/aomhost` directory, so your current x64 practice is right. For x86, the 32-bit architecture, the directory stays, and you copy the Microsoft Visual C++ runtime DLLs into both `bin` and `bin/aomhost`.